**Q: Any real astronomy results from Claude Science?**

Anthropic reported one in its December 15, 2026 announcement: Claude Science built the first full-sky ultraviolet map. The existing surveys each covered only part of the sky, so Claude Science combined and calibrated them, then predicted the roughly one-third of the sky that had never been observed. That portion of the map is therefore a prediction and not an observation. By Anthropic's account, the job took several days, whereas doing it by hand would take weeks.